The contact address entered after clicking **Activate** in Claude Models on Google Cloud (Anthropic managed), the Anthropic-run Claude API reached through a Google Cloud project, has a general use and a conditional one. In general, Anthropic uses it for setup and service notices. The conditional use applies only if you enable HIPAA readiness, in which case Anthropic also records the address with your acceptance of the Business Associate Agreement (BAA).